The chatbot for a meal-kit subscription already talks to Claude, so its developer reuses that key to chart how often employees use Claude each week. Calls to the Claude Compliance API come back as if nothing were there:

```json
{
  "error": {
    "type": "not_found_error",
    "message": "Not found"
  }
}
```

The key is the problem. It is a Developer API key (`sk-ant-api03-...`), a type the Compliance API does not accept. Only a Compliance Access Key (`sk-ant-api01-...`) or a Console Admin API key (`sk-ant-admin01-...`) counts as an accepted key, and a request with any other key, or with no key, gets this 404.

Two endpoints behave differently. `GET /v1/compliance/organizations/{organization_id}/settings` and `GET /v1/compliance/organizations/{organization_id}/security_posture` answer the same requests with 401 `authentication_error`. The developer should switch to one of the two accepted key types and resend.